A blank panel with zero error messages is how a Zoom App behaves when its domain has not been allowlisted. The remedy, per the `zoom-apps-sdk` skill in the Zoom plugin for Claude, is to add the domain in the Zoom Marketplace. Three kinds of entries are required: the domain of the app itself, `appssdk.zoom.us`, and every CDN domain in use. After an ngrok restart during local testing, the URL is different, so the Marketplace configuration, including the domain allowlist, needs updating again.